**Every time I try to start a second line in my message to Claude Code in VS Code, it sends the half-written prompt. How do I type a line break?**

Hold Shift while you press Enter. In the Claude Code extension for VS Code, the prompt box sits at the bottom of the chat panel, and it treats the two key presses differently: `Enter` alone sends your prompt to Claude, while `Shift+Enter` inserts a new line. To write a multi-line prompt, end each line with `Shift+Enter`, and press plain `Enter` only once the whole message is ready to go.